Within about 0.001 of the Segment 1 baseline: that is how close ZCR stayed in validation of later segments' voices, as reported by the QuickDesign skill's UGC video pipeline document. The match comes from Seedance 2.0's audio reference, `audio_urls`. The first segment's extracted soundtrack is handed to Segments 2..N through the `--reference-audio` flag of the QuickDesign CLI, and Seedance 2.0 reproduces the voice character natively:

```bash
quickdesign video generate \
  --provider seedance \
  --reference-image <segN-ref.png> \
  --reference-audio <seg1-audio.mp3> \
  --aspect-ratio 9:16 --duration <Ns> --resolution 1080p \
  --wait -o <segN.mp4> \
  -p '<@Image1 + action + dialogue + no-music + no-subs + 9:16>'
```